# Design note: evaluating a large code-analysis job on Claude Platform

**Context.** The job exceeds one context window. We will try single-model levers before a multimodel design.

**Model upgrade.** Anthropic's tested upgrades cost up to 40% less on typical workloads, and up to 87% less per solved task on a coding benchmark. SWE-bench Pro and Terminal-Bench 3 showed no quality loss. We still test, because two upgrades were more expensive in some tests and Claude Fable 5.2 lost ground on one research benchmark.

**Effort.** Against `high` on long coding tasks, `medium` saved about 30% to 52% and `low` about two thirds, and runs are faster. Score losses reached 34 points depending on task and model; one research agent lost 3.3. Retrying only failures at higher effort saved about 40% over all-`high`, with the pass rate the same or slightly better.

**Orchestrator.** One model delegates to as many as 25 subagents at once. On work of this size, subagents one model down cost about a third less than the orchestrator's model alone at default effort, without measurable quality loss. Routine jobs need their own measurement.

**Automated search.** We will run the Claude API skill's `/claude-api hillclimb` in Claude Code, with modest expectations. On tau2-bench retail with earlier models, one search saved through lower effort and a lower model tier, gained nothing durable from prompt edits, and ended under its own stricter floor. Another, starting from the lower-cost model at default effort, kept nothing. Cache breakpoints from `cost-optimize` cut cost per task with a pass-rate drop inside run-to-run spread.

**Safeguards.** Adoption is judged on a split the search never reads, exposing changes fitted to seen tasks. We repeat the baseline first, since identical runs can differ by several tasks and the adoption gate needs a noise bar.